**`getattr(error, "status_code", None)` in the stream loop (Python)**

`getattr(error, "status_code", None)` reads the HTTP status from a caught `anthropic.APIError` and yields `None` when the error has no such attribute. The Python reference client for Claude Managed Agents sessions with async tools compares the value with 400, 401, 403 and 404, and re-raises on a match. Every other API error falls through to `time.sleep(1)` and a new connection. A stream that closes before the turn is over reaches the same sleep without raising anything.

```python
except anthropic.APIError as error:
    if getattr(error, "status_code", None) in (400, 401, 403, 404):
        raise
time.sleep(1)
```